After two regional teams merged, Olu combined their spreadsheets of office addresses into one long list and submitted it as the company's approved list for the Claude API. The request failed with HTTP status 400, and he suspects that both teams had recorded the same network.

The beta IP Allowlist API, which manages an organization's list of IP address ranges, confirms it with this error:

```
error_code: "ip_allowlist_duplicate_range"
```

The code means that two elements of `ip_ranges` are the same network. Olu does not have to compare every row to find the culprit, because the error's `details` object, of type `BetaIPAllowlistDuplicateRangeErrorDetails`, includes `ip_range`, a string giving the network in normalized form. He finds the two entries that match that network, keeps one of them, and sends the full list again with `POST /v1/organizations/ip_allowlist`.